**LLM gateways and repeated auto mode stops**

An LLM gateway or proxy sits between Claude Code and the API that answers its requests, and it is worth inspecting when auto mode keeps stopping. The stop in question reads `Auto mode is unavailable — the server returned no safety verdict...`. If that stop repeats and your requests pass through a gateway or proxy, check two behaviors: whether it cuts streaming responses short, and whether it rewrites them.